When a study visit happens outside its window and the timing is clinically acceptable, or when a record contains a small documentation error, participant safety, participant rights and data integrity are left unaffected. Departures from the protocol that leave all three untouched form the lower of two deviation classes in Anthropic's clinical-trial-protocol skill (anthropics/healthcare repository), which labels them minor deviations in the preliminary protocols it writes.